Tunde produces a remote interview podcast through a web app that his team wrote. In testing, the host asks a guest to agree to being recorded, but nothing appears on the guest's screen. The missing piece is a listener for `individual-recording-change`, the Zoom Video SDK for Web event that concerns individual recording consent. Its payload carries `state` and `userId`. A state of 'Ask' means that the host is asking for recording consent, and the app should respond by showing a consent dialog. The Zoom plugin for Claude gives this example in its event-handling guide:

```javascript
client.on('individual-recording-change', (payload) => {
  const { state, userId } = payload;
  
  if (state === 'Ask') {
    // Host is asking for recording consent
    showRecordingConsentDialog();
  }
});
```

This event is separate from `recording-change`, which reports cloud recording states such as 'Recording' and 'Paused'.